Sixty percent of the multiple-choice practice questions come from Evidence and Civ Pro when a student's profile names those two as weak. The 60% figure is an example of a general instruction to favor weak subjects, with the condition that only subjects the student's own exam actually tests are eligible. This subject distribution rule governs MBE mode in bar-prep-questions, a skill from the law-student plugin in Anthropic's claude-for-legal repository.